`eager_tool_dispatch` names the eager execution of tool calls in `merchant_agent_runtime`, the merchant agent's Messages API loop in Anthropic's `commerce-agents` repository. A call executes the moment its content block closes, while the model is still writing the rest of the round. A related option, `eager_partial_frames`, affects `ui_partial` frames, the events that carry a component while its call streams: it switches them from structural changes to every visible change. A call's `status` line is sent out as the `label` of the `tool_call` event.